While building an internal dashboard of service account memberships, a contractor named Mei tried fetching "page 2" and "page 3" by number, the way another vendor's API worked. She needs to walk through a large Claude workspace and know when to stop.

The Claude API's List Service Account Workspace Members endpoint paginates by cursor. Each response carries `next_page`, an opaque string that Mei passes back unchanged as the optional `page` query parameter:

```bash
curl "https://api.anthropic.com/v1/organizations/workspaces/$WORKSPACE_ID/service_accounts?page=$NEXT_PAGE" \
    -H "Authorization: Bearer $ANTHROPIC_API_KEY"
```

Her first request omits `page`. Each later request uses the `next_page` value from the response before it, and the loop ends when `next_page` is null, which means there are no more results. The `limit` parameter (default 20, maximum 100) controls page size. Every call needs an `org:admin` OAuth access token; an Admin API key is not accepted.